Claude Platform on AWS keeps three things unchanged for a customer migrating from Amazon Bedrock. AWS IAM with SigV4 request signing is still an authentication method. AWS is still the party that issues the invoice. AWS commitment retirement also stays the same. One billing detail does move: charges come through AWS Marketplace, where Bedrock billed as a native AWS service.